A junior accountant named Deon was told to pull expense reports by hand for a SOX control test, a check that an internal control over financial reporting worked. His reviewer noticed that most of his picks came from the top of each folder and carried round amounts like $500.

Deon was attempting haphazard selection, and the audit-support skill in Anthropic's finance plugin (knowledge-work-plugins repository) gives three steps for doing it. First, select items without any specific pattern or bias. Second, make sure the selections are spread across the full period the population covers. Third, avoid unconscious bias, and the skill's own examples of that bias are always picking items at the top and always picking round numbers.

For Deon this means redrawing from different positions in the folders, across every part of the period, without favoring round amounts.